Four cardiac thresholds are counted when a trial includes ECG or cardiac assessments: a corrected QT interval (QTc) >480 ms, a QTc increase >60 ms, a decline >10% in left ventricular ejection fraction (LVEF), and LVEF <50%. The frequency of such values is reported together with the mean, SD (standard deviation) and change from baseline of each measure. These instructions apply only where such assessments are applicable, and they come from section 9.4.4, Safety Analyses, in Anthropic's clinical-trial-protocol skill (life-sciences repository).